**Pull request description: fix request building for Message Batches (Claude Ruby SDK)**

**What this changes.** Our invoice job submits many Claude API requests at once as a Message Batch. This change touches how the requests are built, which namespace receives them, and what we keep afterwards.

**Classes become hashes.** The earlier draft placed `InvoiceFields`, our `BaseModel` subclass, directly inside a request's `params`. A batch's `params` accept neither `BaseModel` nor `BaseTool` classes, so anything describing a schema or a tool has to be a hash. We keep the class as the single definition and ask it for its schema:

```ruby
schema = InvoiceFields.to_json_schema
```

**Request shape.** `client.messages.batches.create` expects `requests:`, an array in which each hash has the keys `custom_id` and `params`. The helper below builds the basic form of one:

```ruby
def invoice_request(id, text)
  {
    custom_id: id,
    params: {
      model: :"claude-opus-5-6",
      max_tokens: 16000,
      messages: [{ role: "user", content: "List the line items in: #{text}" }]
    }
  }
end
```

**A separate path for beta features.** Runs that use a beta feature go through `client.beta.messages.batches`, with `betas:` written as a sibling of `requests:`. Here `beta_names` comes from our configuration and is empty for ordinary runs:

```ruby
batch =
  if beta_names.empty?
    client.messages.batches.create(requests: requests)
  else
    client.beta.messages.batches.create(requests: requests, betas: beta_names)
  end
```

**Persisting the ID.** The call returns a batch object, and the job now writes `batch.id` to the database immediately. A batch can need up to 24 hours, which is longer than one of our worker processes normally lives, and the collector needs that ID to find the batch later.

**For reviewers.** Please check that no `BaseTool` or `BaseModel` class is left anywhere under `params`, and that `betas:` sits at the top level of the call.